**Catching vulnerabilities that sit between services**

Some security issues lie in the gap between two services, as when a client was meant to validate input and the backend trusts that it did. Anthropic says Claude can catch problems of this kind when several repositories are grouped into one project, which Claude Security allows in the version announced on October 21, 2026.